**Q: My understanding is that the Zoom Video SDK UI Toolkit is a layer on top of the regular Video SDK, not a separate engine. Right? And what stages does a session pass through?**

That's right. The ui-toolkit skill of the Zoom plugin in Anthropic's knowledge-work-plugins repository says the UI Toolkit wraps the Video SDK internally. It gives the session lifecycle as Join → Active → Leave/Close → Destroy. A session begins when you join it and is then active. It ends by one of two routes, leaving or closing, and the final stage is destroying the toolkit instance. The skill's minimal example ties closing to destroying with one line:

```javascript
uitoolkit.onSessionClosed(() => uitoolkit.destroy());
```